**If I kick off a Claude Cowork job and shut my laptop to catch a train, does it stop? And could I have started it from my phone instead?**

It doesn't stop, and yes, you can start from your phone. According to Anthropic, you can begin a Claude Cowork task on your phone and Claude keeps working in the cloud even when your laptop is closed. You can check in, redirect the task or review the result from anywhere. Whether it's switched on depends on your plan. It's available automatically on Pro, Max, Ultra and Team plans, while Enterprise plans can opt in.